After a Skill is removed through the Claude API, the response reports what kind of object was deleted and which one. The kind appears in `type`, fixed at `"skill_deleted"` for Skills, and the removed Skill's ID appears in `skill_id`. A deprecated `id` field repeats that same ID. Together these three fields make up the `DeletedSkill` object, the return value of the Delete Skill endpoint.